A user who wants a deck made by Claude to end up in PowerPoint or in Google Slides has a plugin option in the Claude marketplace that names both programs. Its listing promises "Presentations that export natively to PowerPoint or Google Slides." The plugin is Moda - Slides and Designs, which a user connects and supplies with a brand before asking Claude for a presentation.